# Why a Grid org admin receives two codes from `@Claude connect`

An org admin on Slack Enterprise Grid who asks Claude Tag for a pairing code by sending `@Claude connect` gets a reply containing two codes. One is for the workspace and the other is Grid-wide, and the opening characters show which is which. The Grid-wide code begins with `enterprise_`, while the workspace code begins with `workspace_`. A pairing code can be redeemed once, within 15 minutes of Claude posting it.